**Fields that `computer_toolset_20260801` rejects**

`name`, `display_width_px`, `display_height_px`, `display_number` and `enable_zoom` were fields of the earlier computer use `tools` entry, and the `computer_toolset_20260801` toolset on the Claude API rejects every one of them. A migration deletes all five and changes `type`. This old entry used four of them:

```json
{
  "type": "computer_20251124",
  "name": "computer",
  "display_width_px": 1024,
  "display_height_px": 768,
  "display_number": 1
}
```

With defaults accepted, the replacement is a single field:

```json
{"type": "computer_toolset_20260801"}
```